Copying the opening events of a scheduled deployment into a session create request can fail in Claude Managed Agents (beta): a scheduled deployment takes `system.message` there, but a session does not. Events that presuppose a turn fail too. Before the agent has had a turn, there is nothing for `user.tool_result`, `user.custom_tool_result` or `user.tool_confirmation` to answer, and nothing for `user.interrupt` to stop. All five types are refused in the session's `initial_events` array.